**Questions and answers: Replit's audience of non-coders**

These answers draw on Anthropic's customer case study of Replit, whose Claude-powered AI agent, Agent 4, builds applications from descriptions in natural language.

**How many people use Replit?**
The case study leads with more than 50 million users building applications without coding skills, an audience it credits the AI agent with growing. When it turns to outcomes, however, it gives the figure as more than 40 million users.

**What kind of person does Replit say it has reached?**
Michele Catasta, President and Head of AI at Replit, says he is approached by people who "didn't even feel the permission to create software in their life." He continued: "They always had an amazing business idea. Now they're doing that 0 to 1, complete in Replit."

**Has anyone started without a laptop?**
The case study gives one such example. A developer in India used Agent 4 to build their first applications entirely from a phone, then earned enough to buy a laptop. That person now builds enterprise systems on the platform.

**What do teams outside engineering make?**
Custom analytics dashboards come from marketing teams, and CRM integrations come from sales operations teams.

**Can Agent 4 create automations as well as applications?**
Yes. Replit built a meta-agent, an agent that produces other AI agents and automations from natural-language descriptions. After a user explains a workflow in plain English, Agent 4 can produce something like a daily digest of tasks pulled from Linear, or a Slack bot that queries GitHub.